**Q: I opened the `templates/` folder of the single-agent-loop skill and can't tell what goes where. Which file belongs to which step?**

The single-agent-loop skill in Anthropic's single-agent-loop-kit repository assigns its templates by step. Step 0, the audit, uses `templates/inventory.tsv` and `templates/PLAN.md`. Step 3, where a subagent is folded, uses `templates/skill-template.md` and `templates/skill_loader.py`. The file `templates/tool_spec.md` serves both step 3 and step 4. Step 4, where a kept subagent is called as a tool, also uses `templates/subagent_response.schema.json`. Step 5, upkeep, uses `templates/CONTRIBUTING-skills.md`. The templates sit in the skill's folder, next to `SKILL.md`.